**Q: New to MCP. How do I make part of a prompt variable, so the client can plug in different values each time?**

Give the prompt function parameters. When you define a prompt function in a Model Context Protocol (MCP) server, any of its parameters become interpolation variables, which are named slots whose values get inserted into the prompt. The client provides those values through the arguments dictionary that it passes to `get_prompt`. In a Python client that dictionary is typed `dict[str, str]`, so both the names and the values are strings:

```python
async def get_prompt(self, prompt_name, args: dict[str, str]):
    result = await self.session().get_prompt(prompt_name, args)
    return result.messages
```

A prompt function with a `doc_id` parameter, for example, receives its value from the `doc_id` entry in `args`.